**The `claude plugin eval init` interview**

Run in a terminal, `claude plugin eval init` (Claude Code v2.1.269 or later) opens an interactive Claude Code session for an authoring interview, unless you pass `--bare`. Claude works through five steps:

1. Reads the plugin
2. Asks you what it should do well
3. Proposes cases and graders
4. Writes the case files
5. Runs the cases and reviews the grades with you, checking that the graders score the way you would